**A hidden 400 or 422 error in Claude Code**

An API error with status 400 or 422 may not be visible as such if three conditions coincide: Claude Code is on v2.1.305, many MCP tools are in use, and the connection goes directly to the Anthropic API. Moving to v2.1.306 or a later version reveals what the API actually returned. On the affected version, the unrelated failure can be masked by the context-window message `Prompt is too long`.